The Admin API lets Claude Enterprise organizations read Claude Academy enrollments: which members took which courses, and who completed them. Calling the endpoint takes an Enterprise Admin API key that has the `read:academy` scope. Organizations with HIPAA readiness enabled can't use this endpoint. The capability was announced on December 21, 2026.